A cache lifetime of one hour became generally available to users of the Anthropic C# SDK on 2025-10-27, under the name 1-hour TTL (time to live) Cache Control. The SDK's list of betas grew on that date too, with the new value `context-1m-2025-08-07`. Both changes shipped in version 0.1.0, and version 12.0.0 (2025-12-10) listed them again.